**I added `store.model_request_retention_days` to our self-hosted Claude Managed Agents config, and one of our older servers won't come up anymore. What did I miss?**

The upgrade has to come first. An earlier release of the server fails to start when this setting is present, which fits what you're seeing. The setting concerns the records that the server keeps of each model reply, and `0` turns those records off.

Work in this order:

1. Upgrade every server to the latest release.
2. Set `store.model_request_retention_days`.
3. Restart your servers.

Upgrading only some of them isn't enough, as any server left on an earlier release will fail at startup.